The lead of a small game studio asks why the single rules file that served their build-triage agent should not simply be reused for the new localization agent.

The README of the `openshell-policy` quickstart in anthropics/claude-quickstarts addresses this. In the simpler `../openshell/` quickstart, every Claude Managed Agents session in an NVIDIA OpenShell sandbox gets the same `policy.yaml`, and the README says that stops being enough with a second kind of agent. It gives three reasons. Someone has to decide what each kind may reach. Something has to hold every sandbox to that decision, "including the ones that were edited by hand at 2 a.m." The team also needs a way to find out what a new agent needs that is not "open everything and read the logs". The quickstart answers these with a signed ceiling, a proof and a record.